`execution_identity` must be present on a Managed Agents agent before a scheduled deployment (beta) can be created for it on Claude Platform on AWS; without the field, the request returns a 400 error. The field names the IAM role under which each run creates its session:

```json
{"type": "aws_role", "role_arn": "arn:aws:iam::123456789012:role/example-role"}
```

Agent creation is the only moment the role can be set, and the Claude Console cannot set it. An agent lacking a role has to be replaced by creating another agent that has one.